**Unread output and the primary thread's status**

Unread output, when the agent has a lot of it, lets the server pause scripts, even after a stop other than the budget. In Claude Managed Agents (beta) with async tools, the primary thread then stays `running` until you send a message or an interrupt, unless a call waits on you. A few hours with neither bring a `session.error` event and an idle event with `retries_exhausted`. After an `exhausted` error (a `session.error` whose `retry_status` type is `exhausted`) from outside a model request, the server ends the paused scripts instead.